**Q: I'm new to our nonprofit's finance team and need to pull data out for reports. Which tools in the Chariot plugin for Claude relate to exports, and is there anything for uploads or filters?**

For exports, the Chariot plugin's listing in the Claude marketplace names `create_export`, `get_export` and `get_export_download_url`. They line up with the plugin's stated ability to export your data for reporting. Uploads have two listed tools, `create_asset_upload_url` and `finalize_upload`. Filter views also have a pair, `create_filter_view` and `delete_filter_view`. Those seven names are the export, upload and filter tools shown on Chariot's marketplace page.